To learn which tool really generated a piece of extracted text, for instance whether a PDF went through liteparse or through the pdftotext fallback, a caller of the Claude for Healthcare plugin's doc-extract script reads one field of its JSON result. That field holds `liteparse`, `pdftotext`, `rtf-to-text` or `passthrough`, depending on the extractor that did the work, and it is named `method`.